**How to Set Type and Color with FRONTEND_AESTHETICS_GUIDE.md**

These steps follow the font and theme instructions in `prompts/FRONTEND_AESTHETICS_GUIDE.md`, a prompt file for Claude in Anthropic's archived `riv2025-long-horizon-coding-agent-demo` repository. The instructions sit in two XML-tagged blocks, `<use_interesting_fonts>` and `<use_interesting_themes>`. The font block reads in full:

```
<use_interesting_fonts>
Select distinctive, unique typography that matches the design context. Avoid generic choices like Inter, Roboto, Arial, etc. Push yourself to make interesting, design appropriate font choices. Choose one distinctive typeface as the primary voice, and design the app from there. Load fonts using Google Fonts.
</use_interesting_fonts>
```

1. **Set aside the generic fonts.** Inter, Roboto and Arial are the named examples of what to avoid. The typography should be distinctive and suited to the design context.

2. **Pick a single lead typeface.** One distinctive face serves as the app's primary voice, and the rest of the design grows from it.

3. **Load it through Google Fonts.** This is the font-loading method that the guide prescribes.

4. **Look to established design languages.** The themes block asks Claude to draw on them and combine them in unexpected ways, with the aim of a distinctive interface. Among its references are five IDE and terminal themes: Monokai, Dracula, Tokyo Night, Nord and Everforest.

5. **Choose a primary theme.** That theme defines the core color palette.

6. **Carry the theme through the interface.** The guide names four places to apply it: backgrounds, borders, shadows and gradients.

7. **Commit to the choice.** The themes block closes with the line "Commit to bold choices rather than safe, muted palettes".